**`is_error` (Claude API tool result block)**

`is_error` is the property of a tool result block that tells Claude whether the tool function failed. The tool result block is what a developer returns to Claude after executing a requested tool. The property is set to true if an error occurred during execution, and to false when the tool ran without one. This Python block reports a successful run:

```python
{
    "type": "tool_result",
    "tool_use_id": response.content[1].id,
    "content": result,
    "is_error": False
}
```